**Which parts of the Strict tool use guide should I skip on Claude Opus 4.8?**

*We're staying on Claude Opus 4.8 for now and adding `strict: true` to our tools. Is the whole guide valid for us?*

Two parts weren't written for your model. "When a call doesn't match" and "Streaming strict tool calls" in Anthropic's Strict tool use guide describe only models later than Claude 5.5. Claude Opus 4.8 falls in the earlier group, which is Claude Mythos Preview and every model numbered 5.5 or lower. Don't skip the warning there about when to run tool calls, though. That warning applies to all models, so your Claude API integration on Claude Opus 4.8 should follow it as well.